**Code Review: A Vector Store That Holds Only Numbers**

*Context:* A pull request builds a retrieval-augmented generation (RAG) pipeline in Python, modeled on the Claude Academy course "Building with the Claude API". The draft adds each embedding (the numerical form of a chunk of text) to the course's `VectorIndex` store but discards the chunk text.

**Comment 1: keep the text.** A search against this store can give back nothing but embedding values, and those numbers aren't useful to the caller. What the search has to deliver is the passage from which the embedding was generated. Store the original chunk next to its embedding. If you prefer not to hold the full text there, store at least a reference to it.

**Suggested change.** The course's version walks the two lists together and attaches each chunk under `"content"`:

```python
store = VectorIndex()

for embedding, chunk in zip(embeddings, chunks):
    store.add_vector(embedding, {"content": chunk})
```

**Comment 2: the search code depends on this.** Here is how the course reads results, where `user_embedding` is the embedding of the user's question:

```python
results = store.search(user_embedding, 2)

for doc, distance in results:
    print(distance, "\n", doc["content"][0:200], "\n")
```

The call returns the two most relevant chunks, and the loop treats each result as a pair of a document and its cosine distance, which serves as the similarity score. The expression `doc["content"]` reads the same key that `add_vector` was given when the store was filled. With the suggested change in place, the loop prints each distance and a 200-character preview of the matching chunk.